**Q: I've been building plant reports for years, and I assume the Claude for Manufacturing plugin puts a 0 wherever a result comes back blank. Correct?**

That's mistaken. The README for Anthropic's Claude for Manufacturing plugin sets a rule for its skills called "No invented numbers," and it covers this case directly: an empty result is reported as empty, never as zero. The other half of the rule deals with figures that exist but cannot be read. Those are reported as unreadable and never guessed. Under that rule you should see three distinct things in the output: a real value, a figure marked unreadable, or a result marked empty. The plugin's `trade-study-report` skill, which ranks design options, follows the same idea by never inventing a score for a cell nobody filled in.